**I use Claude Code on my Max plan at home, through Amazon Bedrock at work, and I call the API for a side project. Which of these get the Holiday 2026 double usage?**

Only the first one. The Holiday 2026 usage promotion applies everywhere your plan's limits apply, which includes Claude on web, desktop and mobile as well as Claude Code. On an eligible Max account, your home Claude Code use therefore counts half as much toward your limits. The offer doesn't apply to the API, to usage credits or to other credits. It also doesn't cover Claude or Claude Code used through Amazon Bedrock, Claude Platform on AWS, Google Cloud or Microsoft Foundry.